**`cma-server-values.yaml` and `cma-values.yaml` in the 0.20.0 upgrade**

`cma-server-values.yaml` is the server values file of a Kubernetes deployment of self-hosted Claude Managed Agents, and `cma-values.yaml` is an example of a sandbox values file. To upgrade to 0.20.0, copy the server file and each sandbox file into the top directory of the new archive. Then add this line at the top level of every copy:

```yaml
release: 0.20.0
```

If it is missing, `helm upgrade` fails.